The finance director at an insurer has a report ranking four old systems by size, and she wants to turn the largest number into a budget and a delivery date. One of those systems runs to several million lines.

The number comes from the `assess` step of the Code Modernization plugin for Claude Code. The plugin's README says this size index is a relative measure for ranking systems, "never a schedule or a cost." It can tell her that one system is bigger than another, and it should not be read as months of work or as money.

For the multi-million-line system, the README's advice is to work one module or unit at a time instead of taking on everything at once. The plugin's published step times are rough figures for systems of tens of thousands of lines.